**Amazon Bedrock's ten browser use models**

Amazon Bedrock makes the browser use tool (`browser_toolset_20260801`) available through the Messages API on ten models: Claude Fable 5.1, Mythos 5.1, Fable 5, Mythos 5, Opus 5.5, Opus 5, Opus 4.8, Sonnet 5.5, Sonnet 5 and Haiku 5.5. The Claude API supports four more, namely Claude Fable 5.2, Mythos 5.2, Opus 5.6 and Sonnet 5.6. Amazon Bedrock (bedrock-runtime) is a separate listing with its own set of models.